Who issued the token, whether it has expired, and whether the Video SDK key pairing is right are the points to validate when a Zoom Video SDK iOS app is refused at join with a token or auth error. The backend and the iOS app should also be compared, since they need to use credentials from the same environment and project. This advice comes from the "iOS Common Issues" guide in the Zoom plugin for Claude, which sits under `partner-built/zoom-plugin` in the knowledge-work-plugins GitHub repository from Anthropic.